Testing the transcripts setup does not give a session S3 access to the rest of `transcripts/` in a customer-held bucket under Claude Platform's Enterprise Frontier Safeguards (EFS). The check can put a probe object, provided it uses SSE-KMS, names the stack's key ARN and sends `If-None-Match`. It can list versions with `s3:ListBucketVersions` and clean up with `s3:DeleteObject` or `s3:DeleteObjectVersion`. Each of these grants stops at `transcripts/test-setup/*` and depends on the session's job label, its source identity, being `anthropic-efs-transcripts-check`.

```yaml
- Sid: SetupCheckRemovesItsProbe
  Effect: Allow
  Action: ["s3:DeleteObject", "s3:DeleteObjectVersion"]
  Resource: {"Fn::Sub": "${RetentionBucket.Arn}/transcripts/test-setup/*"}
  Condition:
    StringEquals:
      aws:SourceIdentity: anthropic-efs-transcripts-check
```